A research librarian manages her company's access to analyst reports, and a product team asks her permission to hook that account up to Claude. She has two questions: can the integration change anything in the account, and can it pull in material beyond what the user has rights to? The Claude marketplace listing for IDC Quanta, the connector between Claude and IDC's research library, answers both. It states: "IDC Quanta only retrieves entitled IDC content; it does not create, edit, or delete anything in a user's account." Entitled content means the IDC material a user has rights to access. She tells the product team that the connector's job is retrieval, that it leaves the account unchanged, and that what it returns is limited to each user's entitled IDC content.